**Root-level `anyOf`, `oneOf`, and `allOf` in MCP tool schemas**

`anyOf`, `oneOf`, and `allOf` are schema combinators that the Claude API doesn't accept at the top level of a tool's input schema. When a Model Context Protocol (MCP) server declares a tool that way, Claude Code collects the properties from all branches and merges them into one object, which keeps the tool available to Claude. The server gets whatever arguments Claude picked, so it has to continue validating the combination itself. Claude Code skips the tool instead if it can't produce an acceptable schema, or if feature flag fetching is on and the flags haven't arrived.